**AWS Marketplace plugin: solution, ask and conversation tools**

The AWS Marketplace plugin for Claude has three solution tools on its Claude marketplace listing:

- `search_aws_marketplace_solutions`
- `get_aws_marketplace_solution`
- `get_aws_marketplace_related_solutions`

The listing also shows `ask_aws_marketplace` and `delete_aws_marketplace_conversation`. These five are part of the plugin's 11 tools, alongside three report tools and three file tools.